**Checking an MCP OAuth credential's server, expiry and refresh setup**

When a vault credential's access token has a known expiry, the Anthropic Terraform provider (public beta) shows it as an RFC 3339 value in `expires_at`; with an unknown expiry, that value is absent. The address of the MCP server being authenticated against appears in the Sensitive String `mcp_server_url`, and credentials that support token refresh have their refresh token configuration in `refresh`. The `anthropic_beta_vault_credentials` data source groups these under `items.auth.mcp_oauth`.

```text
mcp_oauth
  expires_at      (String)
  mcp_server_url  (String, Sensitive)
  refresh         (Attributes)
```